**`status: "running"` in a `tool_result` block**

`"running"` is the `status` value that marks a placeholder answer in async tools, which launched on the Messages API on December 9, 2026. Your application puts it in a `tool_result` block to respond to a slow call immediately:

```json
"status": "running"
```

Claude carries on working, and you send the actual result once the tool finishes. Support varies by platform and model. On the Claude API, read `capabilities.async_tools.supported` for a model from the Models API to confirm it.